Hana, who manages tools for a game studio, picks the studio's main GitHub repository in the **Sync from GitHub** dialog and clicks **Create**. The dialog says the repository can't be used as a plugin marketplace, and the message below starts with `Download too large`.

She is registering a skills repository for Claude Tag, and that message means the repository's archive is too big. By default the whole repository downloads as one archive, capped at 512 MiB. She has two fixes. She can move the plugins, which are the bundles of skills that teach Claude tools and processes, into a smaller dedicated repository and register that one. Or she can upload the plugin as a zip file instead of syncing from GitHub.